Tools, resources and prompts are the three kinds of content found on the connectivity side of extending Claude, in Model Context Protocol (MCP) servers. Four other kinds, namely instructions, scripts, templates and assets, belong to the procedural side, and the package that holds them is a skill. This breakdown of what each one contains comes from the quick reference table in Anthropic's December 2025 article on how skills and MCP differ.